An instruction to answer directly and skip deliberation looks like an easy fix for sluggish replies to simple questions. Anthropic tested that approach on Claude Fable 5.2, and the model kept thinking at `medium` effort and every level above it. The delay has a known cause, because at `high`, `xhigh`, and `max` the model thinks ahead of nearly all replies, greetings among them. For turns where easy requests are slow or expensive, lower the effort level.